# Questions and Answers: Adding Tests With Claude Code

**Where do I start if part of my project has no test coverage?**

Have Claude Code identify the untested code first. For a Swift notification service, the prompt could be:

```text
find functions in NotificationsService.swift that are not covered by tests
```

**What comes after finding the gaps?**

Three steps remain in the four-step workflow. The second step generates test scaffolding:

```text
add tests for the notification service
```

The third adds meaningful cases:

```text
add test cases for edge conditions in the notification service
```

The fourth runs the tests and verifies them:

```text
run the new tests and fix any failures
```

**Will the generated tests look like the ones my team already writes?**

Claude Code can produce tests that follow your project's established patterns and conventions. It reads your existing test files so that new tests match the style, the frameworks and the assertion patterns that are already in use.

**How detailed should my request be?**

Be specific about the behavior you want to verify. Your existing files show how tests are written in the project, and your prompt should say what the new ones need to check.

**Can Claude Code find cases that I didn't think of?**

Yes, and asking for this is the suggested way to raise coverage. Tell Claude to point out edge cases you might have missed. By analyzing the paths through your code, it can suggest tests for error conditions, for boundary values and for unexpected inputs, all of which are frequently overlooked.